An office manager is tidying up her saved work in Claude and spots last spring's relocation checklist, a doc she made in Claude Docs and shared with a dozen colleagues. She figures she can remove it now and fish it back out if anyone complains.

That recovery isn't possible. Deleting a doc in Claude Docs is permanent, and there is no trash to restore it from. After she deletes it, the doc becomes unavailable to everyone she shared it with, so all twelve colleagues lose it too.

As the owner, she is the only person who can delete this doc. If the checklist might be useful again, she can first click "Export" and save a copy in a format such as Word (.docx) or PDF (.pdf), and delete the doc afterwards.